**Empty string or null: does it matter which one I use to remove a Claude Tag Bundle's instructions?**

To the Claude Tag API the two values mean the same thing: in an Update Bundle request, either an empty string or `null` in `instructions` clears the Bundle's instructions. The difference arises before the request leaves your machine. Some clients omit a field whose value is `null`, and when `instructions` is missing from the body, the API changes nothing, so the old text remains.

Send the empty string to avoid that:

```json
{
  "instructions": ""
}
```

Make sure it is truly empty. A non-empty string with no visible character, such as a few spaces, gets a `400`. This API is in beta for Claude Enterprise organizations only.